**Q: I started Claude Code in a project and never saw a trust prompt. Does that mean it's loading everything in the project's config?**

Not necessarily. Until you trust a project, Claude Code uses only part of its configuration, and a session can begin before you've granted that trust. Two situations are typical. In the first, you start an interactive terminal session outside a git repository, in a subfolder of a folder you trusted earlier, so only the parent is trusted. In the second, you run `claude -p` or an SDK session in a repository you haven't trusted or, outside a repository, in a folder you haven't trusted directly. In both cases some project settings take effect, such as hooks in settings files, while others, such as `permissions.allow` rules, are not used.